Anjali committed a list of isolation exemptions to her team's repository. It works on her personal Mac, is ignored on a company-managed laptop, and is ignored on a colleague's WSL2 setup.

The list is Claude Code's `sandbox.excludedCommands`, which names commands to run outside the Bash sandbox:

```json
{
  "sandbox": {
    "excludedCommands": ["docker compose *"]
  }
}
```

The key can go in any settings file (user, project, local, or managed), and entries combine into one list. Two conditions can explain her results. First, Claude Code ignores entries in `.claude/settings.json` and `.claude/settings.local.json` when certain managed or `--settings` keys are set, which may be the case on the company laptop. Second, on Linux and WSL2, Claude Code ignores the whole list while `CLAUDE_CODE_SUBPROCESS_ENV_SCRUB` is set to `1`. In that situation, moving the entries to another settings file changes nothing.